**A freeze in the middle that the totals hide**

Users of Renée's document-indexing MCP server complain about occasional stalls, yet her overall stress-test numbers look fine. She suspects garbage collection or a slow leak.

The MCP Inspector's load test can report a run as a time series. The flag `--load-interval <sec>` adds an `intervals` array to the summary, with the run's calls bucketed by completion time. There is one entry per interval, and empty intervals are included, so a GC pause or a slow leak mid-run shows instead of averaging away.

```bash
mcp-inspector --cli <server> --method tools/call --tool-name search \
  --tool-arg query=mcp --load --load-duration 120 --load-interval 5
```

Each entry has `startMs` and `endMs`, followed by the same counts, rates, latencies and message tallies as the totals. Renée looks for an empty bucket or for latencies that climb from entry to entry.